**Missing Windows message loop (Zoom Video SDK for Windows)**

A missing Windows message loop is the cause that the `video-sdk/windows` skill gives for SDK callbacks not firing. The skill belongs to the partner-built Zoom plugin in the GitHub repository anthropics/knowledge-work-plugins and covers the Zoom Video SDK for Windows, a C++ library. Callbacks not firing heads its list of most critical issues, which it describes as drawn from real debugging, and the skill puts the missing loop at 99% of issues. Its guide on the topic, `troubleshooting/windows-message-loop.md`, is marked CRITICAL.